**`safetyCheck`, `asyncAgent` and `blocked` in the Claude Agent SDK for TypeScript**

`safetyCheck` and `asyncAgent` are typed denial reasons on permission-denied advisory messages. The Claude Agent SDK for TypeScript added them in version 0.3.178 so that consumers can match denial causes programmatically. `blocked` is a field on `workflow_agent` progress events, added in version 0.3.199, and it indicates when an agent was blocked by the auto-mode safety classifier.